**Launch-day runbook: a new cost center goes live in claude.ai**

This runbook is for a Claude Enterprise organization that uses project tags, a beta feature of the Admin API for eligible organizations. A project tag pairs a tag key (the category, here `cost_code`) with a value (the code, here `CC-4410`). The steps use the Python SDK, which sends the `ce-project-tags-2026-10-09` beta header itself, and an Enterprise Admin API key with the `write:project_tags` scope in `ANTHROPIC_API_KEY`.

1. **Read the code aloud as if the whole company were listening.** Tag key names and values can be seen by everyone in the organization, so nothing sensitive belongs in either.
2. **Put the value on the tag key's list.** This step applies when the tag key accepts only listed values and the new code is missing. The call takes the tag key's ID, not its name.
3. **Tag the project before anyone starts work in it.** Reports count a project tag only from the moment that it is set. This call takes tag key names.

```python
import anthropic

client = anthropic.Anthropic()

# Step 2: the tag key's ID, then the value
client.beta.organization.apps.project_tag_keys.values.create(
    "tkey_011CApj74oBi3YEPAowfXi4W",
    value="CC-4410",
)

# Step 3: the project's ID, then tag key names and values
client.beta.organization.apps.projects.tags.update(
    "claude_proj_01KGp4eZNug9ri4kE35RSppq",
    tags={"cost_code": "CC-4410", "team": "research"},
)
```

4. **Open the project to the team.** Usage from this point counts toward `CC-4410`.
5. **Wait before checking the numbers.** A change to a project's tags can need some hours to show up in usage and cost reports, so a report that lacks the new code right after step 3 is not yet evidence of a failure.